`actor` is the field on a Claude Compliance API Activity object that says who or what performed the activity. It is a discriminated union: its own `type` value determines which other fields are present. Seven actor types are documented for the Activity Feed: `user_actor`, `api_actor`, `admin_api_key_actor`, `unauthenticated_user_actor`, `anthropic_actor`, `system_actor` and `scim_directory_sync_actor`. A `user_actor` carries `user_id`, for example, while an `api_actor` carries `api_key_id`.